The `data_refreshed_at` timestamp comes with cost and usage responses from the Claude Enterprise Analytics API and marks the point after which the data is incomplete. It does not certify what comes before it, since earlier data might be incomplete too. Cost and usage values can be revised after they first appear, and a month has no fixed date after which its values are final. These report endpoints under `/v1/organizations/analytics/` are legacy but supported, and new integrations should use the Usage and Cost Analytics API.